**Turning MCP off for an organization**

To stop MCP servers from loading in Claude Code, an administrator gives it a managed server list with nothing in it. The shutoff is not absolute. In-process servers that the launching app registers can still load, and so can anything supplied through the `managedMcpServers` managed setting, among the other servers permitted under exclusive control. The empty list is a `managed-mcp.json` file whose server map has no entries:

```json
{ "mcpServers": {} }
```